When a vendor asks about the status of a contract or an amendment, or the matter is a compliance certification, an audit or an insurance certificate, the templated reply should cite the applicable agreement and answer the specific question. It should also carry any required caveats or limitations and explain the next steps and timeline. This guidance on five kinds of vendor legal question comes from the legal-response skill, invoked as `/legal-response` in Anthropic's Legal Productivity Plugin.